**What Step 4 of the clinical-trial-protocol skill leaves on disk**

Anthropic's anthropics/life-sciences repository includes a clinical-trial-protocol skill that builds a study protocol in stages and saves each stage's work under a `waypoints/` folder. Its Step 4 subskill, defined in `04-protocol-operations.md`, covers operations and statistics. It confines its writing to Sections 8-11, and that narrow scope is how its output stays within token limits. One part of the step cannot run unattended: the sample size calculation is interactive and needs input from the user.

Two new files come out of Step 4. The first, `waypoints/04_protocol_operations.md`, holds Sections 8-11. The second, `waypoints/02_sample_size_calculation.json`, holds the results of the sample size calculation.

Two existing files are changed so that they record step 4 as complete. These are `waypoints/02_protocol_metadata.json` and `waypoints/intervention_metadata.json`. The intervention metadata receives two specific edits: the value "04-protocol-operations" is added to its `completed_steps` array, and its `protocol_status` field is set to "sections_complete".

That status describes the protocol accurately. After Step 4 the final sections exist, but they have not been joined to the earlier ones, which remain in `waypoints/02_protocol_foundation.md` and `waypoints/03_protocol_intervention.md`. The user has to proceed to Step 5, which concatenates the sections and creates the final document, `waypoints/protocol_complete.md`.